Priya is building an internal research assistant in TypeScript, and her users want a stop button. Her first attempt hides the spinner, but the requests to Claude and the tool calls keep going in the background.

The Anthropic TypeScript SDK handles this in `BetaToolRunner`, the beta tool-calling loop that `anthropic.beta.messages.toolRunner()` creates. The runner supports cancellation through an `AbortSignal`. Priya creates an `AbortController`, puts its signal in the second argument of `toolRunner()`, and calls `controller.abort()` when the button is clicked.

```ts
const controller = new AbortController();
const runner = anthropic.beta.messages.toolRunner(
  {
    model: 'claude-sonnet-5-6',
    max_tokens: 1000,
    messages: [{ role: 'user', content: 'Do a long task' }],
    tools: [researchTool],
  },
  { signal: controller.signal },
);

// in the stop button's handler
controller.abort();
```

One signal reaches both kinds of work. The runner passes it to its API calls, and it also hands it to each tool's `run` method through the `BetaToolRunContext`.